The signup service of a code-migration product makes two calls for each approved customer: one to register the customer and a second to flag them as eligible. Its developer would prefer a single step.

Claude Platform can create a user profile and mark it as eligible in one request. Add two things to the user profile create request:

- The `platform-efs-attestation-2026-11-05` beta
- The `policy_attestations` field

The field's spelling depends on the SDK language:

| Language | Name |
| --- | --- |
| Java, PHP | `policyAttestations` |
| C#, Go | `PolicyAttestations` |

In the SDK and the CLI, call the beta create method and pass the beta.

The beta and the attestations are identical for Enterprise Frontier Safeguards (EFS) and for zero data retention (ZDR). The signup service can add the same two things whichever of the two the customer gets.